`needs_revision` is the result of `span.outcome_evaluation_end` that leaves evaluation unfinished in Claude Managed Agents (beta). That event signals that one cycle of evaluating an outcome (a goal defined for the agent to work toward) has completed, and `needs_revision` means another cycle follows. By contrast, `satisfied`, `max_iterations_reached`, `failed` and `interrupted` are terminal results, so no further cycle comes after any of them.